During contract talks for a research-summary product, a pharmaceutical client asks the vendor a direct question: who is able to cut off use of the encryption key that covers the client's requests? The vendor's engineer currently holds one key for several clients and is unsure what to answer.

In Enterprise Frontier Safeguards (EFS) on Claude Platform, the ability to revoke follows possession. Whoever holds a key can revoke it, and the revocation applies to the traffic that uses that key. While the vendor holds the key, the vendor can revoke it for the traffic it covers. If the client needs that ability, it should hold its own bucket and key, and the vendor sends the client's traffic through a workspace linked to that client alone. The client can then revoke its key for the traffic that uses it.